**Turning off the model improvement setting in Claude**

The model improvement setting on Claude Free, Pro and Max governs whether chats and coding sessions are used to train Anthropic's models. Once a user turns it off, Anthropic will not use that user's previous or new chats or coding sessions for future model training. The change has a limit: the user's data will still be included in model training runs that are already in progress, and in models that have been trained.